Timeout protection does not require writing an event handler. A developer who wants one finished answer from the Claude API in Python can still stream the request, skip the events entirely, and pick up the complete response at the end. That is why the Python SDK guidance makes streaming the default choice, using `messages.stream()` to send the request and `.get_final_message()` to obtain the whole message.

```python
with client.messages.stream(
    model="claude-opus-5-6",
    max_tokens=64000,
    messages=[{"role": "user", "content": "Outline a five-chapter guide to baking bread"}]
) as stream:
    message = stream.get_final_message()  # no loop over events

print(message.content)
```